Descriptive branch names for local Code sessions were added in Claude Desktop v1.19367.0 (2026-07-07). The name of the branch is derived from your first message in the session. These names took the place of the random adjective-noun names that local Code sessions had used before that version.